The Effort parameter documentation is the place to look before setting `max_tokens`, the response-length cap, for agentic work on the Claude API. Each target model has its own part of that page, and a `max_tokens` value recommended there takes precedence. When none is given, the value to use is 64,000:

```json
{ "max_tokens": 64000 }
```

The same 64,000 is the published starting point for requests running at `xhigh` or `max` effort, on models that accept those effort levels.